**Q: I copied a snippet from an old tutorial that uses `claude-opus-4-1-20250805`. I figured dated model IDs keep working forever, so why doesn't it run?**

A dated ID stops working once its model is retired. Anthropic retired Claude Opus 4.1 (`claude-opus-4-1-20250805`) on August 5, 2026, and all Claude API requests to that model have returned an error since then. The upgrade that Anthropic recommended was Claude Opus 5, so replace the model string in the snippet with `claude-opus-5`. If the snippet disables thinking, remember that Claude Opus 5 allows this only at effort `high` or below. Researchers who need Claude Opus 4.1 itself could request ongoing access through the External Researcher Access Program.